**Q: I'm reviewing my team's prompts. What mistakes does Anthropic say to watch for?**

Anthropic's "Best practices for prompt engineering for 2026," dated November 10, 2025, lists six common pitfalls:

- **Over-engineering.** Longer, more complex prompts are not always better.
- **Ignoring the basics.** Advanced techniques won't help if the core prompt is unclear or vague.
- **Assuming the AI reads minds.** Ambiguity gives the AI room to misinterpret, so be specific.
- **Using every technique at once.** Select the ones that address the specific challenge.
- **Failing to iterate.** The first prompt rarely works perfectly, so test and refine.
- **Relying on outdated techniques.** According to the guide, XML tags and heavy role prompting (assigning the AI an expert persona) are less necessary with modern models, and explicit, clear instructions are the place to start.